Business owners want their emails to sound like them and not like a templated newsletter. That is the stated reason Claude carries the social posts' tone markers over into email drafts. Because any visuals are added later by the owner in their email tool, the draft avoids phrases like "see image above," and it asks the reader for just one action, the most important one. The canva-creator skill in Anthropic's small-business plugin gives these instructions.